Five dollars is the smallest amount you can enter when loading credits during Claude Tag setup. After typing $5 or a larger figure, you confirm the total, and the saved card is charged through the `Buy now` button. Claude Tag, which is Claude working in Slack on Team and Enterprise plans, spends from the organization's usage balance that this purchase funds. The screen is the third setup step, Buy usage credits.